**Q: We pinned `code_execution_20250522` ages ago. Can we just keep it as we move to newer Claude models?**

Don't count on that. Older versions of the Claude API code execution tool aren't guaranteed to stay compatible with newer models. Each time you adopt a new model, check which tool versions it supports, and prefer the newest version your integration can handle.

`code_execution_20250522` is an older, Python-only version, and there is a migration path from it to the latest one. The current versions are `code_execution_20250825`, which supports Bash commands and file operations, then `code_execution_20260120` and `code_execution_20260521`, each building on its predecessor.